The active work items of the Model Context Protocol (MCP) Transports Working Group are found in two places within the `modelcontextprotocol/transports-wg` repository on GitHub. One is the list of open pull requests at `https://github.com/modelcontextprotocol/transports-wg/pulls`. The other is the `roadmaps/` directory at `https://github.com/modelcontextprotocol/transports-wg/tree/main/roadmaps`. The group's charter refers readers to these two locations for what is currently being worked on.